**`AnthropicBedrockMantle` moves the ID into the body**

`AnthropicBedrockMantle`, the Python SDK client for Claude in Amazon Bedrock (`bedrock-mantle`), handles placement of the user profile ID in its latest version. Pass the ID, which attributes the request to an end customer, as `user_profile_id`, and the client writes it to the top level of the request body.

```python
from anthropic import AnthropicBedrockMantle

client = AnthropicBedrockMantle(aws_region="us-east-1")

message = client.messages.create(
    model="anthropic.claude-opus-5-5",
    max_tokens=1024,
    messages=[{"role": "user", "content": "Hello, Claude"}],
    user_profile_id="uprof_011CZkZCu8hGbp5mYRQgUmz9",
)

print(message)
```